# Exercises: Bundles and Claude Tag in Terraform

These problems use the Anthropic Terraform provider with the Claude Tag API, a beta available only to Claude Enterprise organizations. A Bundle target attaches a Bundle to a Slack channel or workspace.

**1. A colleague asks for a module that creates a Bundle, connects a new Slack workspace and attaches the Bundle to a channel. Which parts can Terraform do?**

Only the attachment, through the `anthropic_beta_claude_tag_bundle_target` resource. The provider has no resource for creating a Bundle or connecting a workspace, and claude.ai handles both. The other two Claude Tag resources are `anthropic_beta_claude_tag_slack_channel`, for a channel's setup, settings and removal, and `anthropic_beta_claude_tag_slack_workspace`, for a Slack workspace's settings.

**2. You need to list every Bundle in the organization and where each is attached. Which data sources apply?**

Use `anthropic_beta_claude_tag_bundles` for the organization's Bundles and `anthropic_beta_claude_tag_bundle_targets` for a given Bundle's targets. To read a single item, the singular forms are `anthropic_beta_claude_tag_bundle` and `anthropic_beta_claude_tag_bundle_target`.

**3. Which data sources show the places where Claude Tag is set up?**

`anthropic_beta_claude_tag_slack_workspaces` returns your workspaces that are set up, and `anthropic_beta_claude_tag_slack_channels` returns the channels set up in a workspace. For one of either, use `anthropic_beta_claude_tag_slack_workspace` or `anthropic_beta_claude_tag_slack_channel`.

**4. The same repository also manages the company's Claude Console organization. Is one provider block enough?**

It isn't. That organization is distinct from the Claude Enterprise one, so use the provider's multiple identities and write a provider block for each.